**Q: I assumed my plugin's README was only for developers browsing GitHub. Do users of Anthropic's directory ever see it?**

They do. Anthropic's directory shows a Claude plugin's `README.md` as the listing's description. It should say what the plugin does, how to use it, and what data it sends.

For the example `expense-reports` plugin, the README opens by saying the plugin files, tracks, and approves expense reports. A usage part tells people to attach a receipt and ask Claude to file it. The data part reads:

```markdown
## Data

The plugin sends receipt details and report fields to your Example Corp
account through mcp.example.com. It stores nothing itself.
```

The README also needs at least 40 words, not counting words inside code blocks.